Amazon Bedrock is run by AWS and offers a subset of features, and those availability limits do not transfer to Claude Platform on AWS. Anthropic operates the latter, which matches the first-party API with same-day parity, apart from per-feature exceptions. Managed Agents differs there in three ways. Sessions run autonomously for at most 6 hours before reauthentication. Sessions on self-hosted environments cannot attach memory stores. Self-hosted workers authenticate with IAM/SigV4 or an AWS-Console API key plus the `AnthropicSelfHostedEnvironmentAccess` managed policy, and Console-generated environment keys don't work.